**Q: What's the rule for sampling settings like `top_k` after upgrading the `anthropic` package to 1.x? Delete them all?**

Deleting them is the default. `temperature`, `top_p` and `top_k` must come out of SDK calls on the `anthropic` Python SDK 1.x, and leaving them in place is a breaking error.

One narrow exception lets you move a setting into `extra_body`. All three conditions have to hold together:

1. The code still sends API version `2023-06-01` after the upgrade, which is the version that 1.x sends.
2. The call pins an older model.
3. The call visibly depends on the setting.

If any condition fails, remove the parameter. When a call does qualify, flag its reliance on the sampling setting to the code's owner, because keeping it is their decision.